**RFC 8707 in MCP authorization**

RFC 8707 specifies Resource Indicators, a standard that Model Context Protocol (MCP) authorization builds on. In MCP's OAuth 2.1 flow for HTTP-based transports, the MCP client sends a `resource` value twice: in the authorization URL that it opens in the browser, and again when it exchanges the authorization code for a token. The authorization server then issues an access token for that particular MCP server.